A startup founder wants to study his ultrasound probe for a condition it has never been approved or cleared to treat, and he asks whether the protocol alone is enough to send along. According to Section 6.1.1 of the FDA Clinical Protocol Template in the clinical-trial-protocol skill of Anthropic's anthropics/healthcare repository, it is not. When a device "has not been approved or cleared for the indications the protocol is designed to investigate," a summary/report of test validation studies should accompany the protocol. The condition turns on the specific indications under study, so clearance for some other use does not remove it. He gathers the probe's test validation results into a summary or report and attaches it. The template's preface adds that the protocol is only one piece of what an IND or IDE submission requires.